**Claude availability in Central and Eastern Europe**

Claude, the AI assistant from Anthropic, can be accessed in Bulgaria, Czechia (Czech Republic), Hungary, Moldova, Poland, Romania, Slovakia and Ukraine. These eight countries of Central and Eastern Europe are on the list of supported locations, the places with access to Claude, which is published in the Claude Help Center.